**Q: I fill a prompt template with a variable before sending it to Claude. What should the markup around that variable look like?**

Use an opening XML tag and a closing XML tag whose name describes the content, and put the template variable on its own line between them. For a variable that holds sales records, the pattern is:

```
<sales_records>
{sales_records}
</sales_records>
```

The closing tag repeats the name with a slash in front of it. When your template fills in `{sales_records}`, the inserted data lands inside a labeled block, and Claude can tell where that data begins and ends. The same three-line shape suits other interpolated data: change the variable and choose a tag name that says what it contains.